`blocked_domains` and its counterpart `allowed_domains` decide which sites can appear in results from the Claude API web search tool. With `blocked_domains`, results from the listed domains are never included. With `allowed_domains`, results come only from the listed domains. A tool may set one of them, and a request with both gets a 400 error. Each entry is a bare domain without a scheme, optionally followed by a path, such as `example.com` or `example.com/blog`.

```json
{
  "type": "web_search_20250305",
  "name": "web_search",
  "blocked_domains": ["untrustedsource.com"]
}
```